**I copied a Zoom Video SDK React Native project to a new folder and Metro can't resolve `@zoom/react-native-videosdk`. That means my Android SDK setup is broken, doesn't it?**

No, the Zoom plugin's React Native troubleshooting guide traces this error to the dependency itself. Metro is React Native's JavaScript bundler, and the symptom is a red screen in `src/App.tsx` or the startup bundle saying that the module cannot be found.

The root cause given by the guide is that the dependency points to a relative local link (`../`), which does not resolve in a copied project layout. Its fix is to install a pinned, published version of the package, reinstall node modules and restart Metro. An undetected Android SDK is a separate entry in the same guide, which belongs to the Zoom plugin for Claude in anthropics/knowledge-work-plugins.